An internal fulfillment system may be reachable only from your own environment, yet an agent still needs order data from it. In Claude Managed Agents (beta), the lookup can run inside a sandbox you host, where its access is bounded by three things you set up: internal services, credentials and network egress. It gets nothing beyond those. The arrangement is a custom tool, which is a tool your own code runs, served by the self-hosted sandbox worker.